**Pairing session: a Java report generator that runs out of tokens**

Two developers were looking at a Java SDK tool runner (a beta feature) that asked Claude Opus 5.6 for long weather reports.

"Start with construction," said the senior one. "`client.beta().messages().toolRunner(...)` returns a `BetaToolRunner`. It takes `ToolRunnerCreateParams`, where `.initialMessageParams(...)` holds the first request and `.maxIterations(10L)` bounds the loop."

```java
BetaToolRunner runner = client.beta()
    .messages()
    .toolRunner(ToolRunnerCreateParams.builder()
        .initialMessageParams(MessageCreateParams.builder()
            .model(Model.CLAUDE_OPUS_5_6)
            .maxTokens(1024)
            .addUserMessage("Write a detailed weather report for ten US cities.")
            .addTool(getWeather)
            .build())
        .maxIterations(10L)
        .build());

long ceiling = 8192;

for (BetaMessage message : runner) {
    if (BetaStopReason.MAX_TOKENS.equals(message.stopReason().orElse(null))) {
        long current = runner.params().maxTokens();
        if (current >= ceiling) {
            break;
        }
        long doubled = Math.min(current * 2, ceiling);
        runner.setNextParams(runner.params().toBuilder().maxTokens(doubled).build());
    }
}
```

"What happens to the half-finished answer?" asked the junior one.

"It gets dropped. Calling `setNextParams()` in the loop makes the runner skip its automatic append, so the truncated message never enters the history. The next iteration sends the new parameters exactly as I built them: the same conversation, with a bigger limit."

"And if it is cut off again?"

"The limit goes 1024, 2048, 4096, 8192. `Math.min` keeps it under the ceiling, and at 8192 we break and accept the truncated response. The PHP runner supports the same pattern."

"Why is the setter inside the `if`?"

"That placement makes the loop converge. Only the `max_tokens` branch changes state. A turn that completes normally falls through, the runner appends it, and the loop exits when Claude makes no more tool calls."